**Q: So once I deploy the claude-quickstarts Cloudflare Containers demo, a teammate who starts a session against my environment is running a container that I pay Cloudflare for?**

Yes. Anyone who can create a managed-agent session in your workspace with this `environment_id` gets a container on your Cloudflare bill, because the Worker you deployed starts one container for each session it claims from that self-hosted environment's queue. The README of the demo, in `managed-agents/self-hosted-sandboxes/cloudflare-containers/` of anthropics/claude-quickstarts, states the rule this way: "The environment is the unit of trust."